**Q: My plan for retiring an encryption key in Anthropic Terraform: detach it from the workspace, archive the workspace, destroy `anthropic_external_key`. Sound right?**

That sequence doesn't work. Attaching the key to a workspace is one-way, so there is no detach step. Archiving doesn't help either: `terraform destroy` deletes the key configuration only while no workspace uses the key, and archived workspaces count as users. Once any workspace has used it this way, destroy won't delete it.

What you can do is have Terraform stop managing the key. Use a `removed` block with `lifecycle { destroy = false }` for the `anthropic_external_key` resource. Terraform then lets go of the key configuration without trying to delete it.